Between contracts, Kofi dropped his subscription to the Free plan to save money. Months earlier he'd put a **Public** link to a Claude Code session in his portfolio, showing how he tackled a tricky migration. A recruiter just told him it doesn't open, and Kofi is about to rebuild the whole demo.

He doesn't need to. A **Public** link to a Claude Code session stops opening when its owner moves to the Free plan, but it isn't lost. If Kofi upgrades to a Max, Ultra, or Pro plan at claude.ai/upgrade, the very same link opens again, with no resharing or other step required. The URL in his portfolio can stay as it is. Visitors still have to be signed in to claude.ai to view the session.